To put a Claude Code background session to work in a folder other than the one where agent view was launched, pick one of three routes. If you want to skip the interface, change into the folder with `cd` and run `claude --bg "<prompt>"`. If you keep several repositories under one parent folder, start `claude agents` in the parent and name the child repository in your prompt with an `@<repo>` mention. Otherwise, run `claude agents` in the folder itself. Agent view is in research preview.